Searching for a switch to flip, a backend engineer at a detection-rule authoring tool hopes to turn on an Anthropic program for one customer without involving them.

Claude Platform splits this job between two parties. The engineer's side needs an existing user profile for the customer, which is the ID attached to that customer's Claude API requests. It then creates an enrollment link for that profile and hands the link over. The customer's side opens the link and connects the profile to their own Anthropic organization in the Verification Portal, where organizations apply to programs.

Neither step replaces approval. The customer can use a program such as the Cyber Verification Program through the tool only if their own organization is approved for it. On some cloud platforms there is one more task for the engineer: the tool's cloud accounts have to be linked too.